Organization roles and workspace roles are the two levels of role in a Claude Console organization, the kind of organization used for building with the Claude API. Each member has exactly one organization role, such as admin or developer. The same member also has a role in each workspace they can use, a workspace being the part of the organization in which a request to Claude runs.